**Decision guide: three choices under web-artifacts-builder**

The web-artifacts-builder skill in Anthropic's anthropics/skills GitHub repository gives Claude guidance on three decisions that come up when producing an HTML artifact for claude.ai.

**Is this skill the right tool?** Use it when the artifact is complex and needs state management, routing or shadcn/ui components. The skill is a suite of tools for elaborate, multi-component artifacts built with React, Tailwind CSS and shadcn/ui. When the request can be met with a simple single-file HTML or JSX artifact, the skill is not meant to be used.

**Which visual choices should be avoided?** The design and style guidelines, flagged as very important, name four things to steer clear of: excessive centered layouts, purple gradients, uniform rounded corners and the Inter font. The stated aim is to avoid what is often called "AI slop".

**Should the artifact be tested, and when?** Testing is completely optional, and the skill says to perform it only if it is necessary or requested. On timing, the general instruction is not to test upfront, because doing so adds latency between the user's request and the moment the finished artifact can be seen. The artifact is presented first. Testing follows later if the user asks for it or if issues arise.

When a test is called for, the skill directs Claude to whatever tools are available, which include other Skills and built-in tools like Playwright or Puppeteer.